**I'm a designer, so I'm curious: does anything in the Picsart Media Studio tool list mention Figma, SVG, or fonts? And what about "get" style tools?**

All of those appear. Picsart Media Studio, the Claude marketplace plugin for creating, editing, and rendering videos and images, lists two import tools, `picsart_media_import_figma_paint` and `picsart_media_import_svg_path`, and two font tools, `picsart_media_discover_fonts` and `picsart_media_list_fonts`.

The three tools with "get" in their names are `picsart_media_get_capabilities`, `picsart_media_get_recipe` and `picsart_media_get_scene_schema`. The list also contains `picsart_media_expand_scene_ref`. The word "scene" in two of those names matches the plugin's output, since every result is an editable scene. The listing provides the names alone, without detailing each tool's parameters.